Kiln time is the scarce resource at a shared pottery studio, and its developer already has a plain Python function that reports which kilns are free. She was about to wrap it in a dictionary with `name`, `description` and `input_schema` so that Claude could call it.

With the tool runner in the Claude Python SDK (`client.beta.messages.tool_runner()`, under the `beta` namespace), that dictionary is unnecessary, because a tool is an ordinary function. The `@beta_tool` decorator makes the function runnable and derives the input schema from its signature.

```python
import json
from anthropic import beta_tool

@beta_tool
def list_free_kilns(date: str) -> str:
    """List kilns that are free on a given date.

    Args:
        date: Date in YYYY-MM-DD format.
    """
    return json.dumps({"kilns": ["A", "C"]})
```

The decorated function itself goes into the call, as `tools=[list_free_kilns]`, next to `model="claude-opus-5-6"`, `max_tokens` and `messages`.